Told that his company is eligible for Enterprise Frontier Safeguards on Amazon Bedrock, a developer of an in-house slide-deck drafting tool opens a task to create an Amazon S3 bucket. He believes Claude Opus 5.6 can't run without data retention until one exists.

The bucket isn't required. Eligibility for Enterprise Frontier Safeguards can qualify the customer's own use of Claude Opus 5.6 for zero data retention without S3.

"Can qualify" is not a confirmation, so he should have AWS verify that zero data retention is on for the account before depending on it. If another team connected a bucket earlier, he should also ask AWS whether this model's data goes there. Until the AWS or Anthropic account team confirms, a customer needing zero data retention stays on Claude Opus 5.5. The Cyber Verification Program has separate requirements.